`--scope` is a flag on the Claude Code `claude plugin` shell subcommands that names the settings file the command writes to. Its values are `user`, `project`, and `local`. The `update` subcommand accepts one more value, `managed`, in addition to those three.

```bash
claude plugin install formatter@my-marketplace --scope project
```

This example installs the `formatter` plugin at project scope.